**Q: Our news-digest app leans hard on Claude's web fetch tool and the bill keeps creeping up. Did anything ship that helps with cost?**

Two changes from February 17, 2026 apply, and both cover the web search tool as well as web fetch.

The first was dynamic filtering. Web fetch and web search gained the ability to filter results with code execution before those results reach the context window, which gives better performance and reduced token cost.

The second concerned the price of the sandbox itself: code execution on the Claude API became free when used with web search or web fetch. That waiver is tied to the pairing. Standalone use of code execution has its own pricing.